**I copied the Zoom Rivet multi-client example and didn't set any port variables. What will the two clients listen on?**

With neither variable set, the chatbot listens on 4001 and the Team Chat client listens on 4002. In the multi-client example from the Zoom plugin's rivet-sdk skill, `ChatbotClient` takes its port from the environment variable `RIVET_CHATBOT_PORT`, and `TeamChatClient` takes its port from `RIVET_TEAMCHAT_PORT`. Each value is converted to a number, with the default as a fallback:

```javascript
const CHATBOT_PORT = Number(process.env.RIVET_CHATBOT_PORT || 4001);
const TEAMCHAT_PORT = Number(process.env.RIVET_TEAMCHAT_PORT || 4002);
```

The constants are then handed to the constructors as the `port` option, `port: CHATBOT_PORT` for the chatbot and `port: TEAMCHAT_PORT` for Team Chat.